On Friday afternoon the owner of a bicycle shop learns that the model he has been advertising is sold out. He needs to stop that ad now, move the money to a helmet promotion and switch the bike ad back on when stock arrives.

Windsor.ai for Social Ads, a plugin in the Claude marketplace, handles changes to live advertising as well as reports on it. Windsor.ai's listing says that users can set budgets, bids and targeting, and can pause or enable campaigns, ad sets and ads. Because pausing applies at all three levels, the shop owner can pause the single bike ad and leave the campaign around it running. He can then set a higher budget for the helmet promotion from Claude. When the bikes are back, he enables the paused ad again.